`aws_region` sets the region of a Python `AnthropicAWS` client for Claude Platform on AWS at creation time and takes priority over the `AWS_REGION` environment variable.

```python
from anthropic import AnthropicAWS

client = AnthropicAWS(aws_region="us-west-2")
```

TypeScript and PHP call the same setting `awsRegion`, Go calls it `AWSRegion`, Java and Rust use `.region()`, and C# uses `AwsClientOptions.AwsRegion`. The SDK client for this platform is in beta.